A 400 error keeps coming back when Tomasz tries to create an agent for his university's library help desk. His request to Amazon Bedrock carries a model and a name, and he assumed that permissions could be sorted out afterwards.

The missing piece is `execution_identity`. On the beta Create Agent endpoint of Claude Managed Agents for Amazon Bedrock (`POST /anthropic/v1/agents`), this field is required, and Bedrock refuses a request that names no role or an empty one with a 400 error. The value is an object that points to an IAM role in his account:

```json
"execution_identity": {"type": "aws_role", "role_arn": "<role ARN>"}
```

How Tomasz signs in matters too. Only a caller that signs in as an IAM role can send a role. Because every create-agent request must carry one, only such a caller can create an agent on Amazon Bedrock.